**The fastest Claude model in the July 2024 Cookbook evaluation**

One test question in the Claude Cookbook guide to retrieval augmented generation (RAG), dated July 2, 2024, concerned which Claude model had the fastest comparative latency, meaning the quickest response speed among the Claude models. The judge, Claude 3.5 Sonnet, accepted the generated answer because it matched the reference. At that time the answer was Claude 3 Haiku, the same model that generated the answers in the guide's recorded run.